**Delete RBAC Group (Claude API)**

Delete RBAC Group removes an RBAC (role-based access control) Group, identified by its ID in the request path. It belongs to the Claude API's beta Organization endpoints. The call has a conditional limit: groups that an identity provider provisioned, which carry source type `"scim"`, cannot be deleted via the API while a directory is connected.

```
DELETE /v1/organizations/rbac_groups/{rbac_group_id}
```